A language-learning app guesses whether the tutor's reply is finished by checking for a final period. The trick fails on replies that end with a list or an emoji.

The Claude Messages API reports completion directly in the response's `stop_reason` field, which says why Claude stopped generating. The value `end_turn` is the most common one. It means Claude completed its response naturally, so the app can use it. With the Python SDK, check the value, loop over `response.content`, and read `block.text` from blocks whose type is `"text"`:

```python
client = anthropic.Anthropic()

response = client.messages.create(
    model="claude-opus-5-6",
    max_tokens=1024,
    messages=[{"role": "user", "content": "Hello!"}],
)
if response.stop_reason == "end_turn":
    for block in response.content:
        if block.type == "text":
            print(block.text)
```

One caveat applies to apps that use async tools: a tool call can still be running at `end_turn`, and its result is sent when ready.